# Monitoring and Deployment Servers in the claude-code-setup Plugin

The claude-code-setup plugin, published in the anthropics/claude-plugins-official repository, analyzes a codebase and recommends Claude Code automations. Its claude-automation-recommender skill draws on a reference file, `mcp-servers.md`, that catalogs common MCP servers. MCP stands for Model Context Protocol, and the file describes such servers as a way to extend Claude's capabilities by connecting it to external tools and services.

Three entries in that catalog concern software that is deployed and running. Two of them are brief. Vercel MCP, filed under cloud infrastructure, is rated best for Vercel deployment and configuration. Datadog MCP is rated best for APM (application performance monitoring), logs and metrics. Neither entry includes a table of conditions for recommending it.

Sentry MCP receives a fuller treatment. The reference rates it best for error tracking and debugging, and it names four situations that call for a recommendation:

1. Sentry is already configured, which shows up as `@sentry/*` in the dependencies.
2. The team does production debugging and has errors to investigate.
3. Error patterns matter, and similar issues should be grouped.
4. Releases are tracked, so that deploys can be correlated with errors.

The entry also carries a value statement, which Vercel MCP and Datadog MCP lack. In the words of the reference, "Claude can investigate Sentry issues, find root causes, and suggest fixes."

Sentry MCP and Datadog MCP share a heading in the file but are assigned different jobs. Sentry MCP is the entry for errors and their causes, while Datadog MCP is the entry for APM, logs and metrics.